`GET /v1/compliance/activities` is the Claude Compliance API endpoint that lists activities for the authenticated tenant. The tenant is the caller's parent organization, or the organization itself when it has no parent. The optional query parameter `activity_types[]` takes an array of activity type names and narrows the list to those types. Organization-setting events, whose names begin with `org_`, are among the accepted values. A request cannot include both `activity_types[]` and `exclude_activity_types[]`.

```http
GET /v1/compliance/activities?activity_types[]=org_cowork_enabled
```